The `toolrunner` package (`github.com/anthropics/anthropic-sdk-go/v2/toolrunner`) gives Go programs on the Claude API an automatic tool use loop through `BetaToolRunner`, which is in beta. Each time Claude requests tools, the runner executes them and adds two things to the conversation on its own: the assistant message and the tool results. This happens unconditionally. Code that the developer writes around the runner therefore has no point at which it can refuse a requested call, and a refusal has to come from the tool's handler.